Some network rules cannot be settled automatically with OpenShell 0.1.2 and wait for a human. A mid-path wildcard like `/repos/*/x/**` against a wildcard ceiling can time out, so it is retried and then handed over. Query-parameter rules and GraphQL, MCP or JSON-RPC options come back `unsupported` or untranslated, and `tls: skip`, `enforcement: audit` or missing enforcement return `unsupported`. `allowed_ips` is escalated even though the prover passes it, while `credential_binding` goes unchecked and unused. This is the behavior of agentpolicy in the openshell-policy quickstart of anthropics/claude-quickstarts.